# Design Note: Claude Code Sign-In Behind a Claude Apps Gateway

**Server side.** The Claude apps gateway is a self-hosted server for administrators who deploy SSO and policy in front of Claude Code. It is started from the Claude Code CLI, and the `--config` option, pointing at a `gateway.yaml` file, is required:

```bash
claude gateway --config gateway.yaml
```

**Ordinary sign-in, for comparison.** `claude auth login` signs a user in to an Anthropic account and `claude auth logout` signs the user out. The login command offers `--email` to pre-fill the address, `--sso` to force SSO authentication, and `--console` to use Anthropic Console with API usage billing in place of a Claude subscription.

**Gateway sign-in.** None of those flags belongs in onboarding instructions when managed settings require a Claude apps gateway sign-in. In that case the user runs the bare command in a terminal, on Claude Code v2.1.316 or later:

```bash
claude auth login
```

Should the command point the user to `/login`, the user runs `/login` inside `claude`.

**What support staff can read.** The JSON printed by `claude auth status` carries three useful fields:

| Field | Content | Version |
| :- | :- | :- |
| `authMethod` | One of `none`, `claude.ai`, `oauth_token`, `api_key`, `api_key_helper`, `third_party` | |
| `configDirectory` | The configuration directory that the CLI uses | v2.1.268 or later |
| `loginExpiresAt` | A stored login's latest expected end date, or `null` | From v2.1.318 |

Tooling that reads `loginExpiresAt` has to accept `null` as well as a date.